`zoom_rooms:write:digital_signage_library_playlists:admin` (or the same string ending in `:master`) is the granular OAuth scope for changing Zoom Rooms Digital Signage playlists, according to the Zoom plugin's granular scopes reference. It is listed for five operations: adding a library playlist, updating one, deleting one, updating a playlist's content items and updating a playlist's published rooms.

```
zoom_rooms:write:digital_signage_library_playlists:admin
zoom_rooms:write:digital_signage_library_playlists:master
```